The sign-up form that Helen, a library systems administrator, generated with AI looked finished. Then a patron who navigates by keyboard reported being unable to reach the submit button. Helen had assumed the tool would handle that without being asked.

Claude Academy's course "AI Fluency for Builders" warns against this assumption in Lesson 7, "Discernment for user experience": AI does not get accessibility right by default. The lesson prescribes two steps. A builder first specifies accessibility in the request, and then audits what comes back. Specifying alone is not enough. Helen should write her accessibility requirements into the description of the form, and once it is rebuilt, test it with the checks the lesson lists: color contrast, screen reader and keyboard navigation.